A QA engineer is writing checks against an example sign-in system and needs to know what happens when a stale or garbled credential is presented. Should her test expect an exception or inspect a returned value?

For the sample `AuthSystem` in Anthropic's guide "Scaling agentic coding across your organization", shown as Claude Code's response, she inspects a value. The `verify_token` method decodes the JWT and returns a dictionary for both error cases instead of raising:

```python
try:
    payload = jwt.decode(token, self.secret_key, algorithms=['HS256'])
    return {
        'valid': True,
        'user_id': payload['user_id'],
        'type': payload['type']
    }
except jwt.ExpiredSignatureError:
    return {'valid': False, 'error': 'Token expired'}
except jwt.InvalidTokenError:
    return {'valid': False, 'error': 'Invalid token'}
```

It catches `jwt.ExpiredSignatureError` to report "Token expired" and `jwt.InvalidTokenError` to report "Invalid token". The guide's own expiry test works this way, asserting `result['valid'] == False` and `result['error'] == 'Token expired'`.